Keeping agency, judgment, and responsibility in one's own hands while working with AI systems is described as being "the human in the loop". Students who want to hold on to that role, and to write a personal AI collaboration policy, are taught both in AI Fluency for students on Claude Academy.